Publishing a transcript with an entry in the GitHub repository anthropics/claude-code-playground comes with a condition: it has to be read from start to finish first. During that reading it is checked against the rules for the entry that precede this one, among them no secrets or credentials, no internal links, no customer data and no mention of unreleased models. The condition applies only if a transcript is published, and it appears in the pre-flight checklist, `_template/PREFLIGHT.md`.